Consider an agent in Claude Managed Agents (beta) that asks an internal inventory tool about an item, and the MCP server behind the tool reports a tool error. The server is wrapped as custom tools, so the self-hosted sandbox worker forwarded the call over its open MCP session and is the party that receives the error. The worker passes the failure on in a form that the model can react to: it posts an error tool result.